The Code of Conduct for Anthropic's GitHub repository anthropics/k12-teacher-skills defines its scope in two parts. It applies to all project spaces, which include issues, pull requests, discussions and any other communication channels associated with the project. It also applies outside those channels when an individual is representing the project in public spaces.